**How far back does the Console's sign-in history go for my Claude OAuth app, and can I tell who each entry is?**

It covers 28 days. Open your app in the Claude Console with the Admin role and choose the User events tab, which lists each sign-in from that window. Signing in with Claude is in beta, so this can change.

An entry shows a Connection ID if the sign-in has one. That ID identifies the sign-in connection, the lasting link between your app and the user's Claude account.

Identifying the person depends on scope. With the `openid` scope, the Identity field displays the `sub` value from the user's ID token claims, which you can compare with the `sub` your app received for that user.